A dropped event, in Claude Managed Agents webhooks (beta), is one whose final delivery attempt failed. Anthropic makes up to three attempts per endpoint and event. Once the last one fails, the event isn't queued for later delivery, and nothing tells you that it was lost. Webhooks are therefore not a durable log of what happened to your sessions, vaults or other resources. An application that needs every state transition must reconcile, which means listing or fetching the resources through the API to catch what the webhooks missed.